**Q: Am I right that nothing in the Zoom Apps SDK should be called until `config()` has been called?**

Correct. `config()` has to be called before any other Zoom Apps SDK method. If your app calls another method first, the SDK returns the error code `NOT_CONFIGURED`, which means that `config()` has not been called yet. The "Common Issues" troubleshooting page in the Zoom plugin, found in Anthropic's knowledge-work-plugins repository, gives the fix as calling `config()` before any other SDK method:

```javascript
const config = await zoomSdk.config({...});
// other SDK calls come after this
```

The same page's diagnostic workflow says that a "not configured" JavaScript error in the console has the same remedy: call `config()` first.